A C# developer building a sermon-preparation app installed `BetaAutoResumeHandler` on the Anthropic client so that long commentaries finish on their own. She wants to know which calls it affects, whether users will see repeated paragraphs, and how it is charged.

The handler automates Resumable Messages, a beta Claude API feature that continues paused turns. It applies to requests through `client.Beta.Messages` in C# and Go; the equivalent path is `client.beta.messages` in Python and TypeScript, `client.beta().messages()` in Java and Rust, and `$client->beta->messages` in PHP. For those requests the SDK enables Resumable Messages, sends the `resumption-2026-10-08` beta header, and merges the output of all the requests into a single response.

Its stream does not repeat text from before a pause, so readers see each paragraph once. One response does not mean one charge: the API bills every request that the SDK sends.